**Q: My admin says she invited me to our Claude Console organization so I can use Claude Code. Does that mean I'm all set, or is there more on my side?**

The invitation is only the admin's part. Each user invited to a Claude Console organization completes four steps before using Claude Code:

1. Accept the Console invite.
2. Check the Claude Code system requirements for your machine.
3. Install Claude Code.
4. Log in with your Console account credentials.

Because your access comes through the Console, the credentials to use in the last step are the Console ones. After installing, run `claude` in your terminal to reach the login. You can sign in to Console with or without creating an API key, although the keyless option requires Claude Code v2.1.242 or later and isn't offered in every setup.